Cells that lack a cell type label can receive a predicted one after semi-supervised training, and the probabilities of those predictions are available too. The bio-research plugin's `scrna_integration.md` (scvi-tools skill) obtains them with two forms of one method:

```python
predictions = scanvi_model.predict()
soft_predictions = scanvi_model.predict(soft=True)
```

It also saves the latent representation from `get_latent_representation()` in `adata.obsm["X_scANVI"]`. The model that supplies all three outputs is scANVI, the extension of scVI that uses cell type labels.